A privacy team that reviews data processing agreements (DPAs) from customers as well as from vendors does not need a separate tool for each kind when it uses Anthropic's claude-for-legal repository. The direction of a given agreement, customer or vendor, is either detected automatically or settled by asking, and a single skill then handles the review. That bi-directional skill is `dpa-review`, part of the Privacy Counsel Plugin (`privacy-legal`), and it is invoked as `/privacy-legal:dpa-review [file]`.